Sometimes a usage report should cover only some of a tenant's organizations. In Claude for Government, a tenant administrator handles this on the beta **Analytics** page of the tenant admin portal, and one setting excludes an organization from both the on-screen figures and the exported CSV files. To do it, find the organization in the **Organizations** list, clear its checkbox, and click **Apply** to load the chosen settings.